Deploying the tunnel stack is what makes an MCP tunnel carry traffic. A tunnel created in the Claude Console stays idle until the stack is running inside your network and has dialed in with the tunnel token. Docker Compose runs the stack on a single host, and Helm runs it on a Kubernetes cluster. Each supports the programmatic-access flow, where the stack fetches the token and registers a CA certificate itself, and the manual flow, where you do those steps. MCP tunnels on Claude Platform are in research preview.